`.input(MyInput.class)` is available on `BetaToolUseBlock`, the beta tool call block in the Anthropic Java SDK for the Claude API. The non-beta blocks `ToolUseBlock` and `ServerToolUseBlock` have no `.input()` method. Their input is read with `._input()` and then converted, either to a `Map` or to your own class. A class given to `.convert(...)` must be a record or carry `@JsonProperty` on its fields.

```java
// BetaToolUseBlock
betaBlock.input(MyInput.class);

// ToolUseBlock or ServerToolUseBlock
block._input().convert(Map.class);
block._input().convert(MyInput.class);
```